The contract amendment from a solar-panel installer is one line long: swap the current safeguards arrangement for the no-retention option. A developer on the quote-drafting product wonders how much of the customer's setup must be rebuilt.

A move from Enterprise Frontier Safeguards (EFS) to zero data retention (ZDR) on Claude Platform is a traffic move and nothing more. The eligibility mark on the installer's user profile covers both programs, so it stays. The developer sends the installer's requests through the workspace for ZDR traffic, unless the rules for stopping ZDR apply. Each request continues to carry the installer's user profile ID. The usual preparation for moving traffic still comes first: check how to serve customers without EFS, and ask the installer before rerouting if it holds its own bucket.